The task-management skill in Anthropic's productivity plugin has a short rule for the question "what am I waiting on". It tells Claude to read the Waiting On section of `TASKS.md`, the task file shared between Claude and the user, and to note how long each item has been waiting. The skill's conventions also call for waiting items to include "since [date]".